# Worked Example: Giving Claude Access to an Issue Tracker in Claude Desktop

Priya is working in a local session in the **Code** tab of Claude Desktop, signed in with a Claude account. Partway through, she wants Claude to create issues for the bugs it has found. She needs a connector, which is an MCP server that is set up through a graphical flow.

Connectors can be added during a session as well as before one, in local and SSH sessions with a Claude account. Priya clicks **+** next to the prompt box. Her menu shows **Connectors**, so she selects it and then **Browse connectors**. A menu showing **Add connectors** would have opened the directory from that entry. With neither entry, she would have clicked **Plugins** in the sidebar, where connectors and plugins share one directory.

She connects her issue tracker and asks Claude which connectors the session has configured. Claude can now create issues directly. Other connectors let it read a calendar or send messages.

Her team also has an internal tool that the connector directory doesn't list. Two routes remain for it: adding an MCP server manually, or creating a custom connector.

Later Priya opens Cowork, the part of the Desktop app for longer agentic work. Cowork takes its connectors, skills, and plugins from the configuration behind **Customize** or **Plugins** in the sidebar, which is the one place to manage all three. That configuration syncs through her claude.ai account, and Cowork does not source them from the CLI's `~/.claude` directory.